Priya is trying out a deployment server by hand in her terminal. Halfway through a tool call, the server needs more from her, such as a target name and a yes or no, and she wonders whether she must cancel and start again.

She doesn't have to. In MCP, a question that a server asks mid-call is an elicitation. It can arrive as a legacy `elicitation/create`, a modern MRTR round, or a task that reaches `input_required`. `mcpdo`, the experimental command-line client in the `@modelcontextprotocol/inspector` package, prompts inline for all three when it runs on an interactive TTY. In form mode, Priya gets one prompt per field and then a review step. In URL mode, `mcpdo` prints the URL and waits until she confirms she has finished. With `--format json` or without a TTY, there is no inline prompt; the command returns `elicitationPending` instead.